**Q: If I hook Google Workspace up to @Claude, the token from the sign-in ends up on whichever identity profile I picked. Is that right?**

Yes. Google Workspace is the example of an OAuth-based connection given by the `config-guide` skill of the claude-tag-troubleshoot plugin, where a connection means an authenticated link between @Claude and an external service. An OAuth-based connection walks the admin through the provider's consent flow. The token that results is then stored as a credential on the chosen identity profile. You choose that profile during installation: under Claude in Slack in the claude.ai admin settings, you select the identity profile that should carry the integration before adding the connection and completing the consent flow.